**Finding out which Claude API rate limit was hit**

When traffic to the Claude API goes past one of an organization's per-minute limits, the response names the limit in question. Suppose an application is within its requests per minute (RPM) and input tokens per minute (ITPM) but goes over its output tokens per minute (OTPM). That single overage is sufficient for an error, and the description points to OTPM. The error that carries this description is the 429 error.